**"A central force" for AI spending and effort**

"We needed a central force that was actually thinking about where we were spending time and resources," said Chief AI Officer Bethany Miles of her company's AI efforts. The governance structure it created has two parts: a steering committee of C-suite executives, sponsored by the CEO, that reviews the portfolio at regular meetings, and an AI office that reports into that group. This is the arrangement Advantage Solutions, a retail services company, set up around its Claude deployment.